**A term with the Claude for Legal law-student plugin: a timeline**

This illustrative timeline shows where a student might use the commands of the law-student plugin, part of Anthropic's Claude for Legal repository.

**First day.** The student runs `/law-student:cold-start-interview`, an about-you interview that asks about classes, bar and learning style. A long-term study plan can then be built with `/law-student:study-plan`, which also updates an existing plan.

**Each reading assignment.** `/law-student:case-brief` briefs a case in whatever format the student prefers. Before class, `/law-student:cold-call-prep` predicts the questions the professor will ask and drills the student on them.

**Week by week.** `/law-student:outline-builder` builds an outline in the student's own format or extends one already started. For active practice there is `/law-student:socratic-drill`, in which the plugin asks, the student answers and the plugin pushes back. `/law-student:flashcards` generates flashcards or drills them, Leitner-style.

**Short study blocks.** `/law-student:session` runs a focused session of N questions and updates the plan. It is backed by the same study-plan skill as `/law-student:study-plan`.

**Before finals.** `/law-student:exam-forecast` analyzes past exams and forecasts what is likely to be emphasized.

**Bar season.** `/law-student:bar-prep-questions` supplies MBE (Multistate Bar Examination) questions or essay questions, targeted at the student's weak subjects.

Outputs from Claude for Legal plugins are drafts and do not constitute legal advice.